**Q: HubSpot CRM v3: how do I list records, and how do I add one?**

Both operations use the path `/crm/v3/objects/{type}`, according to the endpoint reference of the hubspot-api skill in Anthropic's claude-tag-plugins repository. A `GET` lists records and accepts the params `limit` (at most 100), `after`, `properties` (comma-separated), `propertiesWithHistory`, `associations` (a comma-separated list of object types) and `archived`. A `POST` to the same path creates a record, with the body `{properties, associations?}`, in which `associations` is optional. This request lists up to 100 contacts with two named properties and their company associations:

```
GET /crm/v3/objects/contacts?limit=100&properties=email,jobtitle&associations=companies
```